Before recommending a planning aid to his trainees, a lab head wants to know where its advice comes from. He asks whether the approach to choosing research projects rests on published work that his group could read.

For the scientific-problem-selection skill, part of the bio-research plugin in Anthropic's anthropics/knowledge-work-plugins repository, the basis is stated at the top of its instructions. The skill describes itself as a conversational framework for systematic scientific problem selection based on Fischbach & Walsh's "Problem choice and decision trees in science and engineering" (Cell, 2024).

The framework is conversational in that Claude asks the scientist questions, summarizes the answers and asks for more detail. It is systematic in that the discussion then moves through numbered modules, such as Risk Assessment and Decision Tree Navigation. The lab head can give his trainees that 2024 Cell citation.